Building in-meeting UI or participant views calls for events from the joined meeting with very low latency, and the Zoom plugin for Claude matches that need to the Zoom Meeting SDK. As its event-subscription guide describes it, the setup complexity is low and the scope is meeting-specific. A custom meeting UI follows three ordered steps: retrieve the meeting details through the `zoom-rest-api` skill, join the meeting, and listen to SDK events, with `zoom-meeting-sdk` as the second skill in the chain.